**What does "cannot be approved for this organization" mean?**

*I've handled plenty of `access_denied` redirects in Claude Platform OAuth linked billing, usually with `the user declined the request`. Today one read `the request cannot be approved for this organization`. Same handling?*

This one is more specific. It tells you that the Claude organization the person selected isn't able to approve your app. Ask them to pick a different organization, and send them to approve again with a new pushed authorization request.

Compare that with `the user declined the request`, which the linked billing beta uses for a cancelled approval, an empty organization list and problems in your own app's setup alike. That wording leaves you to investigate, whereas this one points at the selected organization. In both cases, the attempt made no connection.